`TitledMultiSelectEnumSchema`, from Model Context Protocol (MCP) proposal SEP-1330 (created 2025-08-11), is the TypeScript type for an elicitation choice that allows several selections and gives each value a display name. In each option, `const` is the enum value and `title` is the name displayed for it.

```typescript
export type TitledMultiSelectEnumSchema = {
  type: "array";
  title?: string;
  description?: string;
  minItems?: number;
  maxItems?: number;
  items: {
    oneOf: Array<{
      const: string; // Enum value
      title: string; // Display name for enum value
    }>;
  };
};
```

The proposal's own JSON example of this variety puts `anyOf` inside `items` rather than `oneOf`. As a Final SEP it is a historical record, and the current specification governs.